Marisol coordinates events for a small nonprofit. Every month she gathers notes from several files, pulls details from a service she has linked to Claude, and assembles a summary document. She has been doing it one question at a time, pasting each answer into a draft, and she wishes she could just say what she wants at the end.

Claude Cowork is built for that way of working. In a Cowork session, Marisol describes an outcome, for example "put together this month's event summary," and Claude works through the steps needed to reach it. Those steps can include reading files, using her connectors (the services she has linked to Claude), and creating documents. She can start the session on claude.ai or in Claude Desktop, and then choose when Claude asks for her approval.